In a fast-moving corner of infectious disease research, Mateusz keeps learning about results at conferences months before they appear in any journal. He is drafting a grant and wants to see what competing labs have posted publicly but not yet published.

The bioRxiv / medRxiv connector, one of the Claude for Life Sciences connectors, covers that gap. It gives Claude access to the bioRxiv and medRxiv preprint servers, so Mateusz can search, retrieve and analyze scientific manuscripts in biological and health sciences by asking Claude in plain language.

He should keep in mind what a preprint is. These manuscripts are non-peer-reviewed and come before formal journal publication. When Mateusz cites one in his grant, he is citing work that reviewers at a journal have not yet vetted, and he should describe it that way.